`memory_stores.create`, found under `client.beta` in the Python SDK, makes a new memory store for Claude Managed Agents (beta), the container that lets an agent keep information across sessions. It takes a `name` and a `description`:

```python
store = client.beta.memory_stores.create(
    name="User Preferences",
    description="Per-user preferences and project context.",
)
print(store.id)  # memstore_01Hx...
```

The object that comes back has an `id` shaped like `memstore_...`, and a session uses that value to attach the store. The C# and Go SDKs capitalize the three fields as `Name`, `Description` and `ID`.